**Q: I build my Claude Code plugin on Windows, so backslashes in the `plugin.json` paths should be fine. Right?**

They are not allowed. Component paths use forward slashes only, even on Windows, so `".\\commands"` is invalid. That is one of four rules for every path in the manifest's component fields:

1. The path must be relative, never absolute.
2. It must start with `./`, which means relative to the plugin root.
3. It cannot use `../` to navigate to a parent directory.
4. It must use forward slashes.

`"./commands"` and `"./src/commands"` both pass. `"/Users/name/plugin/commands"` fails because it is absolute, `"commands"` fails because it lacks `./`, and `"../shared/commands"` fails because it climbs to a parent directory.